**`models[]` as a silent filter on `/analytics/usage` and `/analytics/cost`**

`models[]` limits a Usage and Cost Analytics API (beta) request to the model names it lists. A name that the API doesn't recognize raises no error and simply matches nothing. The legacy Claude Enterprise reports (`usage_report`, `cost_report`, `user_usage_report`, `user_cost_report`) treat the same input differently and answer with a 400 error. After a migration, a successful response therefore says nothing about whether each listed model name was spelled correctly.